A retailer's dashboard should show every Message Batch, a group of Claude requests submitted together, that its review-tagging pipeline has created. The developer has started a `while` loop that tracks cursors by hand.

That loop is unnecessary. The Claude API's list methods return results in pages, and the Anthropic Python SDK has auto-pagination: a `for` loop over the list call walks through items on all pages, requesting further pages when needed.

```python
from anthropic import Anthropic

client = Anthropic()
all_batches = []
for batch in client.messages.batches.list(limit=20):
    all_batches.append(batch)
```

The loop continues past the first page, so `limit=20` doesn't stop it at 20 batches. With the async client, the same iteration uses `async for`:

```python
import asyncio
from anthropic import AsyncAnthropic

client = AsyncAnthropic()

async def main() -> None:
    async for batch in client.messages.batches.list(limit=20):
        print(batch.id)

asyncio.run(main())
```